Will a 400,000-word archive fit in a single prompt? A 200k-token window, at roughly 150k words, is too small. A 1M-token window is large enough by either estimate: about 750k words on Claude models before Claude Opus 4.7, and about 555k words, or 2.5M Unicode characters, on the current tokenizer introduced with Claude Opus 4.7. The lower estimate of 555k words is the one to plan around for Claude Fable 5.1, whose context window is 1M tokens.